Renaming a tool without updating a URL filter on Claude Platform's web fetch tool makes the whole request fail, since each filtered name needs a match in `tools`: client tools for `client_tool_results`, server tools for `server_tool_results`. Adding a tool has a different effect. An `"only"` filter leaves the newcomer out as a URL source, while `"except"` lets it in. These `url_sources` filter entries are written as `tool_reference` objects; this one assumes a client tool named `run_code` is defined:

```json
"client_tool_results": {
  "type": "only",
  "tools": [{ "type": "tool_reference", "name": "run_code" }]
}
```